**Q: I saw "critical errors" listed separately from accuracy in Anthropic's acceptance criteria for agents. What does the term mean, and who decides what's on the list?**

In the playbook from Anthropic's forward deployed engineering (FDE) team, acceptance criteria are everything that approvers will judge an agent on, and critical errors are one part of them. They are a short list of mistakes that the agent must never make, or that must always be caught. The list is agreed upon with risk and compliance. The two items connect through tiering: sorting types of risk into tiers allows the team to set accuracy targets per risk tier. This work happens in Step 05, Design the acceptance criteria.